**`context.history_file` in Claude Code plugin evals**

`context.history_file` is a `case.yaml` field that names a saved `.jsonl` transcript. `claude plugin eval` (Claude Code v2.1.269 or later) continues that conversation, sending the case's prompt as the next user turn. When the command's target is a path such as `.`, the case skips the baseline arm by default, meaning the set of runs without the plugin that is normally used for comparison. Pass `--ablation with-without` to run both arms.

```yaml
schema_version: "1.1"
name: follow-up-turn
context:
  history_file: transcript.jsonl
```